A help desk technician is on a call with a developer whose Claude Code session still runs dynamic workflows, although the company disabled them on the Claude Code admin settings page. He wants a quick check that the developer can read out to him.

He asks the developer to run `/status` in Claude Code and find the `Organization policy` line. When `ANTHROPIC_BASE_URL` points the session at an LLM gateway, a service that forwards model requests to a provider, the line reads:

```
not fetched with a custom ANTHROPIC_BASE_URL
```

In such sessions, turning off dynamic workflows on the admin page doesn't stop developers from running them. The technician can then look for the variable in the developer's shell or in a settings file, including the repository's `.claude/settings.json`. An admin keeps workflows off by setting `disableWorkflows` to `true` in a managed settings file or MDM policy.